**`anthropic-workspace-id` in the AWS usage analytics request**

`anthropic-workspace-id` is a request header that appears in Anthropic's Claude Platform on AWS example for the beta Get Token Usage By Dimension endpoint (`GET /v1/organizations/analytics/usage`). There it takes its value from the environment variable `ANTHROPIC_AWS_WORKSPACE_ID`. Neither the Claude API example nor the Google Cloud (Anthropic managed) example for this endpoint sends it.

```bash
-H "anthropic-workspace-id: $ANTHROPIC_AWS_WORKSPACE_ID"
```